**The `cwd` field of an MCP server entry in Claude for Desktop**

`cwd`, in a Model Context Protocol (MCP) server entry of Claude for Desktop's `claude_desktop_config.json`, names the directory in which the server's command runs. It must be the absolute path to the project directory. Running `pwd` on macOS or Linux, or `cd` in Windows Command Prompt, from that directory prints the path. On Windows, the JSON path needs double backslashes (`\\`) or forward slashes (`/`):

```json
"cwd": "C:\\ABSOLUTE\\PATH\\TO\\PARENT\\FOLDER\\weather"
```